Changing a digital flipbook's background color, auto-flip, password, controls or player look and feel means editing its display settings in Flipsnack. A user can make these edits from Claude, and can likewise change the collection's title, description or visibility. Claude asks before applying any such update, since the action carries a destructive marking. The capability comes from the Flipsnack connector listed in the Claude marketplace.